**Q: Which model does the built-in Auto mode check run on in Claude Desktop on 3P? I assumed it was whatever the user picked for the session.**

By default it's Claude Sonnet 5, though some sessions use a different model. Claude Code's built-in safety check, which reviews Auto mode actions when your provider doesn't, sends Claude Code's own ID for Sonnet 5: for example `claude-sonnet-5` on a gateway, or `us.anthropic.claude-sonnet-5` with your region's prefix on Amazon Bedrock. Your assumption can hold in two cases. The check can fall back to the session's own model if you set `inferenceModels` without that exact ID, or if its first request in a session fails. Setting `autoModeClassifierModel` to a model your provider serves keeps the check on one model, as long as the built-in check hasn't ended.